**Questions and answers: reply mode in the Claude Tag workspaces data source**

These answers concern `anthropic_beta_claude_tag_slack_workspaces`, a data source in the public beta Anthropic Terraform provider.

*What is a reply mode?*
It is the setting for how Claude takes part in a Slack channel. The schema places it at `items.settings.reply_mode` and offers four nested attributes: `always_awake`, `automatic`, `mention_only` and `thread`.

*Do the four modes have options of their own?*
None are listed. The nested schema of each mode contains no attributes.

*Does a workspace store a reply mode?*
Only a channel stores one, and no settings level passes one on, so `settings.reply_mode` is always null on a workspace.

*Where is the origin of the reply mode reported?*
Each item has a read-only `sources` attribute, which says for every setting what settings level its value comes from. `reply_mode` is one of its six members, next to `enabled`, `environment_id`, `guest_policy`, `instructions` and `model`.

*What does `items.sources.reply_mode` say?*
When a channel stores a mode, the level named is that channel. When nothing is stored and the request uses `include_inherited=true`, the level is `default`.

*What does Claude do in a channel that has no stored mode?*
It follows the reply mode chosen in Slack if one was chosen, and `automatic` otherwise. Once a mode is stored, it can be changed but never cleared.